**Q: Is it true that the agents-md mod's tests confirm a Claude Code session still starts normally with no telemetry provider present?**

Yes. `$.telemetry` is the noun that belongs to Claude Code's telemetry plugin, and the agents-md mod's `tests/register.test.ts` checks the session start both with and without a provider for it. Where a test seats a provider for that noun, the start hands `$.telemetry` the mode row alone. That row is `agents_md_mode`, which records the configured mode and `is_interactive`. Where no provider is seated, the start goes on untouched. The test file covers the mod's default mode, `claude-md-or-agents-md`.